Fifty results and five results mark the points where a Common Room prospect list gets adjusted. At 50 or more, the instruction to Claude is to give a summary and propose a narrowing filter; under 5, it is to say which criterion should be loosened. Each later request modifies the filter already in place instead of launching a fresh search. This is the refinement rule in the prospect skill of the partner-built Common Room plugin.